Regular expressions hold a meal-planning app together: they pull ingredient lists out of Claude's prose, and a hand-written loop calls the grocery and nutrition lookups one at a time. The developer wants to replace both without leaving her Google Cloud project.

Claude Models on Google Cloud (Anthropic managed), which is the Claude API run by Anthropic with Google Cloud handling access and billing, supports structured outputs, including strict tool use and typed structured output helpers. These target the parsing problem. For the lookups, forced tool use, parallel tool use and programmatic tool calling are supported, as is message streaming with fine-grained tool streaming.

The tool runner, the MCP connector and client-side MCP helpers are also offered, but all three are in beta. Before she picks a model, the Availability heading on each feature's page tells her which models support it.